**Q: I'm a regular member on my company's Claude Team plan, and there's no export button in my settings. Is exporting only for personal accounts?**

Members on Claude Team and Enterprise plans can export their own chats, but the organization has to enable it first. An Owner or Primary Owner needs to turn on the setting called "Allow members to export their own data". With that on, you follow the usual steps: open Settings > Privacy on the web app or Claude Desktop and click "Export data". Since the button isn't showing for you, ask one of your organization's owners whether that setting is on.